An engineer at a video game studio has just shut down a compromised MCP tunnel that connected Claude Enterprise to the studio's build-status MCP server. One of the Owner's attempts to revoke a token failed, a file of saved tunnel logs sits on a safe system, and nobody is sure what comes next.

The response to an MCP tunnel compromise has a reporting and investigation stage with three steps:

1. Contact your Anthropic account team, and report any token revoke that failed.
2. Rotate OAuth tokens and secrets: those issued by each server that the tunnel routes to.
3. Review the saved tunnel logs and your MCP servers' own logs for unrecognized activity.

For the studio, the failed revoke goes into the message to the account team, and the log review covers both the saved tunnel file and the build-status server's logs.